**Readers who want to check the answer**

Volunteers at a community seed library ask a Claude-powered app when to sow beans or how to store bulbs. The answers come from the library's own how-to articles, but volunteers keep emailing Adaeze, the developer, to ask which article an answer came from. Some want to read more, and others want to double-check before advising a visitor.

Citations on search results in the Claude API solve this. A search result is a block that carries one document's text together with its title and source. When the app sends each matching article this way with citations enabled, Claude's answer comes with the title and source of each article it used.

Adaeze sets each article's source to its web address. Her app can then place a link to the right article next to the sentence that drew on it.